**`service_accounts.workspaces.add()` (Claude Admin API, Python)**

`client.beta.organization.service_accounts.workspaces.add()` puts a service account in a workspace with a given role. Workload identity federation (WIF) depends on it: token exchange needs the service account to be in the workspace named by the federation rule. With `sa` as the created service account:

```python
client.beta.organization.service_accounts.workspaces.add(
    sa.id, workspace_id="wrkspc_...", workspace_role="workspace_developer"
)
```

Skip the call if the rule uses the Default Workspace, where the service account is already present. The method requires an `org:admin` OAuth token and a Python SDK release from August 26, 2026 on.